**The Compliance API feed says Claude Approvals got turned on for our whole organization, but none of our admins touched the setting. How?**

Check the actor on the `claude_code_approvals_org_settings_updated` activity. In the Claude Compliance API feed (`GET /v1/compliance/activities`), this type records Claude Approvals being set to on or off for the entire Claude organization. When the actor is a person, that person set it in the organization's settings. A `system_actor` means a policy file in one of the organization's repositories turned it on, which fits what you describe. An `anthropic_actor` means Anthropic staff turned it off. The `system_actor` and `anthropic_actor` cases happen only where the organization had no saved value for the setting.